Wen operates the hosts where his organization's Claude Code cloud sessions run. He wants to know which rules from outside those machines can change what auto mode permits.

On a Claude Code self-hosted runner (public beta on Team and Enterprise plans), Anthropic's control plane can send auto mode classifier rule lists along with a session and ask the runner to apply them. An admin of Wen's organization may have written some of the entries. There are three lists:

- `environment`: an entry can make the classifier allow more, and it can also make it allow less.
- `soft_deny`: an entry blocks an action, unless the user explicitly asked for it or an `allow` exception applies.
- `allow`: these entries are the exceptions to `soft_deny` entries.

Wen chooses which of them reach his sessions with the runner flag `--server-auto-mode-lists`, which requires Claude Code v2.1.295 or later.